**Q: I thought Claude's thinking was just on or off. Why does a colleague's request have `"type": "between_tools"` in it?**

On and off is only part of the picture. In the Claude API's beta Messages API (`POST /v1/messages`), the `thinking` parameter, which configures Claude's thinking, accepts four configuration types: `enabled`, `disabled`, `between_tools` and `adaptive`. Your colleague's request uses one of the four:

```json
{"thinking": {"type": "between_tools"}}
```

Check your model before copying it. Which `type` values are accepted depends on the model, so a value that works for one model may not be accepted by another. What happens when you omit `thinking` is also model-dependent, so leaving the parameter out doesn't necessarily mean the same thing as sending `disabled`.